**Which MCP tunnels to archive when only an Owner's account is at risk**

An unknown certificate or an unknown token is what justifies archiving a tunnel, a permanent action, when the suspected compromise is limited to an Owner's account. A Claude Enterprise MCP tunnel that has neither stays unarchived. Should every tunnel turn out that way, the compromise response ends, and the engineer who runs the stack is told. Finding out which case applies is the job of the step that comes first in this scenario: checking each tunnel.